A tutoring app sends many requests to Claude for each student chat, and its developer wants to pull up all the spans from one chat together. So far she matches them by timestamp.

The attribute `gen_ai.conversation.id` does this grouping. It is on Anthropic SDK OpenTelemetry spans for requests, including `anthropic.messages.create`, `anthropic.messages.count_tokens`, and `anthropic.messages.batches.<method>`, and it holds the ID that the application passes with the conversation ID option. The option is `conversation_id`, with these names in other languages:

- TypeScript, Java, and PHP: `conversationId`
- C#: `ConversationId`
- Go: `option.WithOpenTelemetryConversationID()`

She passes the chat's ID with each request and then filters spans by that value. Without the option, the attribute holds the ID of the session thread that the span belongs to, and on spans with no thread it is absent.